Detailed instruction sets are a recommended use case for Claude's prompt caching, the feature that lets the API resume from a stored prompt prefix. A cached prefix can hold extensive lists of instructions, procedures, and examples that fine-tune Claude's responses. Where developers often include only an example or two, caching lets them get even better performance by supplying 20+ diverse examples of high-quality answers.